A task budget survives server-side compaction that occurs in the middle of an agentic turn. The budget, a Claude API beta feature (header `task-budgets-2026-03-13`), is an advisory token allowance for everything Claude does in response to one user message without tool results. Compaction during that turn does not reset it. Whatever the turn consumed before the compaction is still counted against the allowance afterward.